**`PermissionRequest` hooks alongside a permission host**

`PermissionRequest` hooks in Claude Code run when a tool call needs permission, and they still run when a permission host is present. A permission host is what receives the prompt in a programmatic run, such as an MCP tool passed with `--permission-prompt-tool` or the Agent SDK's `canUseTool` callback. For a call that reaches either one, the hooks run alongside the host, and whichever decides first applies.